**Testing a model for tone as well as accuracy: the Lyft case**

A support assistant can be judged on whether its answers are correct and also on how it sounds. Lyft, the ride platform, tested both when it chose a model for customer support, as Anthropic's case study of the company describes.

The state of Lyft's support before Claude helps explain the attention to tone. The experience felt robotic to customers, who went through rigid workflows and got copy-pasted replies that missed their actual circumstances. Agents were closing chats as fast as they could without time to understand each problem, and signs of burnout were starting to appear.

Lyft's team ran comprehensive tests across multiple models, looking at quantitative performance and at qualitative factors. "We tested accuracy of the response and the ability of the AI models to have the tone and persona that represented our brand," said Elyse Hovanesian, Lyft's Product Lead for AI in Support. She reported that Claude models were best for Lyft's needs on both measures. The case study does not say which Claude versions were tested.

Personality proved to be the deciding dimension. Lyft needed an AI that felt like Lyft, meaning confident and capable but also warm and genuine, and the team was determined not to build "a dreadful chatbot that no one wants to interact with," in Hovanesian's words.

She linked personality to outcomes as well. By her account, Claude's personality "felt organic," customers talked more and opened up about their problems, and that additional detail enabled Lyft to solve the problems better.